**Q: I'm new to Claude Managed Agents and would like my agent to begin each run with some background notes already available. How do I set that up, and where does the agent find them?**

Use a memory store. Create it with `POST /v1/memory_stores` and a body holding `name` and `description`; the description is shown to the agent.

```json
{"name":"<name>-memory","description":"<what it holds — shown to the agent>"}
```

Seed it with `POST /v1/memory_stores/$MEMSTORE_ID/memories`:

```json
{"path":"/context.md","content":"..."}
```

Then attach it through the `resources` array of a session or deployment. The store is mounted under `/mnt/memory/<store-name-slug>/`, and `mount_path` on the resource gives the exact path. Anthropic's launch-your-agent skill notes that if a raw memory-store call is rejected on its beta header, you should replace `managed-agents-2026-04-01` with `agent-memory-2026-07-22` for that call.